The `advisor` setting in a Claude Managed Agents (beta) agent's `multiagent` block gives the session's primary thread an advisor: a model it can consult mid-turn for strategic guidance. Typical uses are planning an approach, moving past an obstacle, and reviewing work before finishing. The setting is disabled by default. Its enabled form has exactly two fields, `type` and `model`:

```json
{ "type": "enabled", "model": "claude-opus-5-6" }
```

Advisor models are not available on Amazon Bedrock.